**The `ANTHROPIC_DEFAULT_*_MODEL` variables for team deployments**

`ANTHROPIC_DEFAULT_FABLE_MODEL`, `ANTHROPIC_DEFAULT_OPUS_MODEL`, `ANTHROPIC_DEFAULT_SONNET_MODEL` and `ANTHROPIC_DEFAULT_HAIKU_MODEL` are environment variables that pin Claude Code to explicit model IDs. They matter when Claude Code is deployed to a team on Claude Platform on AWS, the Anthropic-operated Claude API with AWS authentication: with the IDs pinned, a new release doesn't move everyone at once. An example set of values:

```bash
export ANTHROPIC_DEFAULT_FABLE_MODEL=claude-fable-5
export ANTHROPIC_DEFAULT_OPUS_MODEL=claude-opus-4-8
export ANTHROPIC_DEFAULT_SONNET_MODEL=claude-sonnet-5
export ANTHROPIC_DEFAULT_HAIKU_MODEL=claude-haiku-4-5
```